# Worked Example: Following a Contract Review Run

You ask an agent in Claude Managed Agents (beta, header `managed-agents-2026-04-01`) which of 300 contracts have a change-of-control clause. The agent writes a workflow, a program that runs many agents, and starts a run of it. These events reach the session's stream.

**1. The run is announced.** `workflow_run.created` gives the run's ID, name, description, and declared phases:

```json
{
  "type": "workflow_run.created",
  "id": "sevt_01abc...",
  "workflow_run_id": "wrun_01J8XkN5uT3vHpLqRfWdY2",
  "name": "Find change-of-control clauses",
  "description": "Reads each contract and lists those that have the clause.",
  "phases": [
    {
      "id": "wrph_01Kd3a1f3",
      "name": "Read the contracts",
      "description": "Reads each contract for the clause."
    },
    { "id": "wrph_01Kd3b7c9", "name": "Reconcile the findings", "description": null }
  ],
  "processed_at": "2026-10-09T14:01:45Z"
}
```

Your client marks the run open and draws two progress rows.

**2. Work begins.** `workflow_run.status_running` follows, possibly after a delay. It would arrive again on each resume from a budget pause, though a resume after an interrupt might not send it.

**3. A phase opens.** `workflow_run.phase_started` has `workflow_run_phase_id` set to `wrph_01Kd3a1f3` and no name. The saved `phases` list translates that to "Read the contracts."

**4. Threads appear.** Each thread the run creates sends `session.thread_created` with the run's `workflow_run_id`, which marks it as part of this run. Status events from these threads share the stream and identify themselves with `session_thread_id`.

**5. The phase closes.** `workflow_run.phase_ended` points back through `phase_started_id` to the `id` of the start event from step 3. It doesn't report whether the reading was completed, since the same event is sent when a run's end closes a phase that is still open.

**6. The run ends.** Every started phase has ended before `workflow_run.status_ended` arrives. The agent then answers, "41 of the 300 contracts have one."